**Q: We've got a messy customer base: a parent company that's on Anthropic's ZDR eligibility list, two of its subsidiaries, and one contact who signed up with Gmail. Can I wave the subsidiaries through?**

Not on the parent's match alone. When you check end customers against the zero data retention (ZDR) eligibility list for Claude, every legal entity gets its own check. That applies to subsidiaries and to government agencies. The parent's match extends to related entities only if Anthropic confirms that in writing, so run each of your two subsidiaries separately.

As for the Gmail contact, disregard personal email domains like `gmail.com` when matching. Find the primary domain of that contact's company and compare it, along with the company's legal name, against the list.